An invalid parameter value error from the Claude Platform Compliance API is a 400 `invalid_request_error` returned when a query parameter's value fails validation. Its message opens with the parameter name, adds the element's position if the parameter is an array, and then states the constraint that failed. An unsupported activity type and an unparseable date look like this:

```text
activity_types[].0: Input is not one of the permitted values.
```

```text
created_at.gte: Input should be a valid datetime or date, invalid character in year
```

Correct the named parameter and resend.